Getting as many as 300k output tokens from a Claude model takes three things: the Message Batches API, a supported model, and a beta header. Supported Opus versions are Claude Opus 4.6, 4.7, 4.8, 5, and 5.5. Claude Sonnet 4.6, 5, and 5.5 also qualify, as does Claude Haiku 5.5, whereas Claude Fable 5.2 is absent from the set. The header that enables this beta capability is `output-300k-2026-03-24`.